# One agent or the signing key? Comparing two shutdown procedures

Self-hosted Claude Managed Agents has two procedures for withdrawing access under workload authorization grants (beta). A grant is a short-lived JWT that the server signs to identify an agent and trades at an authorization server for an OAuth token. The right procedure depends on what has to be cut off.

## A single agent must lose access

1. Remove the MCP server's entries and toolsets from the agent. Do the same for every subagent that appears in any of the agent's versions. New calls under the grant fail after this, though one in progress can complete.
2. Ask the authorization server to refuse the agent and those subagents and to revoke their tokens.
3. Restart every server. A token that a server holds becomes usable again if the entry returns before all restarts are done.
4. If another vault credential exists for that MCP server, revoke it where it was issued.

The `wag` credential and its vault remain in place. The procedure targets the agent, so its author keeps the use of other allowed agents.

## The signing key has leaked

Whoever holds the key can sign as any agent, and a leaked key works until every authorization server drops it.

1. Immediately follow each leak rule of the issuer setup. Authorization servers count among the receivers that those rules cover.
2. Have each authorization server revoke your agents' tokens.

## What the two share

Both include revoking tokens at the authorization server, and in both cases a revoked token can keep working until its expiry.